Priyanka handles software for a veterinary clinic group and is writing an internal guide to the add-ons that staff use with Claude. For the one that reads the managers' captured meetings, she needs the exact list of operations it offers. That add-on is the Vibe AI plugin, and its Claude marketplace listing shows ten tools, the named operations that the plugin provides to Claude:

```
get_meeting
get_meeting_outline
get_memo
get_summary
list_meetings
list_memos
list_summaries
search_meeting_transcript
search_meetings
search_memos
```

The names fall into three groups by prefix. Four begin with `get_`: `get_meeting`, `get_meeting_outline`, `get_memo` and `get_summary`. Three begin with `list_`: `list_meetings`, `list_memos` and `list_summaries`. The remaining three begin with `search_`: `search_meeting_transcript`, `search_meetings` and `search_memos`. Priyanka copies all ten names into her guide under Vibe AI.